**Onboarding briefing: managing limits on Claude Platform on AWS**

Teams used to the Claude API's standard Console workflow will meet several differences on Claude Platform on AWS, where the rate limits apply but billing and limit management differ.

**The increase button has another name.** The standard way to ask for higher rate limits or a higher monthly spend cap is **Request tier increase**, on the Claude Console's **Rate limits** page (`platform.claude.com/spending/rate-limits`). Anthropic support (`support.claude.com`) can also raise limits and is the standard contact for urgent needs. On Claude Platform on AWS, the button on that page for rate limits and the spend cap is **Request higher limits**.

**The button needs permissions in two places.** The person who uses it needs the Admin role in the Claude Console and two IAM actions: `ListAccountRateLimitIncreaseRequests` and `CreateAccountRateLimitIncreaseRequest`.

**Workspace controls are narrower.** In general, a Claude API organization can set spend and rate limits for each workspace as protection against overuse, and those limits can never raise the organization's own. Claude Platform on AWS does not offer per-workspace rate limit configuration. It also has no spend limits for the default workspace, a restriction that it shares with Claude Models on Google Cloud (Anthropic managed).

**On-call staff should know what `retry-after` does and doesn't say.** This Claude API response header holds the number of seconds to wait until a request can be retried, and a retry sent sooner might fail. Some 429 responses lack the header. The spend-cap 429, which concerns the maximum an organization can spend on the API each calendar month, never includes it.